# Design note: layout of our new Claude Code plugin

We are building a Claude Code plugin, `my-plugin`, which our agent will load from a local directory through the Claude Agent SDK. This note records how the directory is arranged and why.

**Manifest.** A plugin typically has a manifest at `.claude-plugin/plugin.json`. The file is optional: without it, Claude Code auto-discovers the components from the directory layout. We will include one to match the usual shape, and anyone editing it must keep the JSON valid.

**Skills.** All of our skills go in `skills/`. Every skill has a subdirectory to itself containing a `SKILL.md` file, as in `skills/my-skill/SKILL.md`.

**No `commands/` folder.** A plugin may also have `commands/`, which stores skills as flat Markdown files such as `commands/custom-cmd.md`. Claude Code supports both locations, but `skills/` is the one to use for new plugins, so we are leaving `commands/` out.

**Other components.** The remaining pieces each have a fixed place:

| Path in the plugin | Contents |
|---|---|
| `agents/specialist.md` | A custom agent, meaning a specialized subagent for a specific task |
| `hooks/hooks.json` | Event handlers that respond to tool use and other events |
| `.mcp.json` | Definitions of Model Context Protocol (MCP) servers |

**Nesting.** `.mcp.json` is a file at the top level of the plugin. The `skills/`, `agents/` and `hooks/` folders are siblings of `.claude-plugin/`, with `my-plugin/` as their shared parent. That parent is the plugin root, and it is the path we hand to the SDK's `plugins` option.